Tunneled MCP servers are servers in your private network that an MCP tunnel routes traffic to, and Claude Platform offers two ways to use them once the tunnel stack is running. You can add one to an agent when you create a Claude Managed Agents session, or you can call the same servers from the Messages API. The tunnel stack is the software you deploy inside your network. MCP tunnels on Claude Platform are in research preview.